Elena works with several MCP Inspector tabs open, and when a test server crashes she restarts the whole Inspector to clean up, losing her other connections too.

**Active Sessions** in the MCP Inspector web client makes that unnecessary. A session is a connection that the web backend holds open, and this list shows every one of them, from every tab. She opens it with the **Active sessions** button in the header, just left of **Client settings**.

Each row gives the server and its session ID, the transport, the status, the creation time, when a tab was last attached (`now`, or `never`), and the number of events queued for a tab to collect. With these details Elena can find a session that outlived its tab or whose server crashed, and end it without restarting the Inspector.